Who sends a Claude Code launch message affects how many engineers open it and how quickly they start in the first week. Messages from admins or tooling teams consistently trail those from a senior leader, whose name marks the rollout as a company priority and not an optional experiment. The Claude Code communications kit therefore recommends securing a CTO, CIO or SVP Engineering to send or co-sign. It provides an executive sponsor variant meant to be sent from that leader's own account, under their own name.